Priya, a backend developer at a small consultancy, wants to move her Python research agent from her laptop into a container. She assumes a plain Python base image will do and wonders why a colleague told her to add Node as well.

The Claude Agent SDK drives the Claude Code CLI under the hood, so the image has to carry that CLI next to the Python code. The Claude Cookbook recipe "Hosting your agent", published May 22, 2026, shows a working build. It starts from `python:3.11-slim`, installs Node.js 20 from NodeSource, and adds the CLI at a pinned version:

```bash
curl -fsSL https://deb.nodesource.com/setup_20.x | bash -
apt-get install -y --no-install-recommends nodejs
npm install -g @anthropic-ai/claude-code@2.1.140
```

In the recipe these commands share a single `RUN` step, which installs `curl` and `ca-certificates` first and purges `curl` at the end.